**Q: The Anthropic provider's Bedrock memory store exports a `resource_arn`. That's the IAM role the store runs under, isn't it?**

No. On `anthropic_beta_bedrock_memory_store`, `resource_arn` is the ARN of the memory store itself, not of an IAM role. A memory store is the named container for agent memories on Amazon Bedrock that the resource manages.

The attribute is read-only, and its value never changes. Don't assume that it is always filled in, though: it is null for a store that was created without one. To attach the store to a session, use the separate `id` attribute, which has the form `memstore_...`.